**Self-test: predict what each extended thinking request does**

Each case below is a Messages API request to Claude Opus 4.5 with extended thinking, the deprecated mode that you turn on by setting `thinking` to `{"type": "enabled"}` with a `budget_tokens` value for Claude's reasoning. Decide on the outcome before you read the answer.

**1. `budget_tokens` is 800 and `max_tokens` is 4,000.**
The budget is too small. The minimum is 1,024 tokens.

**2. Both `budget_tokens` and `max_tokens` are 8,000.**
This breaks the other budget rule. The budget has to be less than `max_tokens`, so that there is room for the answer.

**3. `max_tokens` is 0 to pre-warm the prompt cache, and the usual budget is included.**
The combination doesn't work. A request whose `max_tokens` is 0 can't carry a budget, which rules out cache pre-warming with extended thinking.

**4. The first turn of a cached conversation uses a budget of 2,048, and the second uses 12,000.**
The cached messages miss on the second turn, because the budget changed between requests. Pick one value and hold it for the entire conversation.

**5. The request forces Claude to call a particular tool.**
It returns an error. Forced tool calls are incompatible with extended thinking.

**6. The developer expects fresh thinking after each tool result, but has enabled no beta.**
The expectation is wrong. In this mode, thinking between tool calls needs a beta.